A grant-discovery service needs to scan ten foundation websites at once. Its developer begins creating ten identical stored agents, reader one through reader ten, assuming every parallel job needs its own slot in the helper list.

One stored reader is enough in Claude Managed Agents (beta). A coordinator's roster, the list of agents it can delegate to, holds up to 20 unique agents, and the coordinator may spawn multiple copies of each one. The limit of 20 counts distinct agents, so ten parallel readers consume a single entry. In Python, the fragment inside the `multiagent_20261001` block is:

```python
"subagents": {"type": "enabled", "predefined_agents": [reader.id]}
```

Each delegated piece runs in its own thread with a fresh context window. A separate cap governs those: at most 25 child threads per session, idle ones included, and finished threads can be archived if a long session needs more. The coordinator's `system` prompt should say how many to run at once.